After joining a new company, a developer copies over a podcast show-notes agent that is supposed to look up each guest online. Sessions run to the end and produce notes, yet every web lookup inside them fails. The agent's configuration has both web tools enabled.

One place to check lies outside the agent. The organization's web search and web fetch settings, on the Console's **Capabilities** page at `https://platform.claude.com/settings/capabilities`, also apply in Claude Managed Agents sessions. If an admin turns a tool off there, calls to that tool return an error result to the agent, and the session continues. That matches notes being written without the lookups, even with `"enabled": true` on `web_search` and `web_fetch` in `agent_toolset_20260401`.

The developer asks an admin whether either tool is switched off on that page and, if so, to turn it on.